Two TypeScript tools at a comics publisher talk to Claude through proxies. The script formatter must put its key in `X-Api-Key`, which its proxy reads. The cover-blurb writer has no key at all, because its proxy adds the credential.

With v1 of `@anthropic-ai/sdk` (API version `2026-10-21`), the key goes out as `Authorization: Bearer <key>`, and `Authorization: null` in `defaultHeaders` serves both tools. The formatter sets the header itself and uses the null to stop the key from going out in `Authorization` as well:

```typescript
const client = new Anthropic({
  apiKey,
  defaultHeaders: { "X-Api-Key": apiKey, Authorization: null }
});
```

The blurb writer uses `Authorization: null` to declare that the client has no credential and the proxy supplies it. In v0, either `"X-Api-Key": null` or `Authorization: null` could say that. Version 1 accepts only `Authorization: null`, so a client relying on the other form must be changed.